An engineering lead is splitting a desktop video project for Mac into tickets and wants one ticket per stage of a call, so that nothing between startup and shutdown is missed.

The macOS Lifecycle Workflow in the video-sdk skill of the Zoom plugin, a partner-built Claude plugin in Anthropic's knowledge-work-plugins repository, supplies such a list. Its flowchart for a Zoom Video SDK app has eight stages, each leading to the next:

1. Fetch token
2. Initialize SDK
3. Attach delegates
4. Join session
5. Start camera/mic/share
6. Process participant and media events
7. Leave session
8. Cleanup windows and SDK resources

The first three stages come before the app joins, the fourth through sixth cover joining and being in the session, and the last two cover the exit. The lead can write eight tickets in that order.